Finding the few calls that slipped through a large migration is easier on the `anthropic` Python SDK 1.x than a manual read would suggest, because almost all leftover 0.x usage is a type error against the new release. "Almost" matters: a clean result does not prove that nothing remains. Provided 1.x is installed and the project has one set up, the tool that surfaces these errors is the type checker, for example `mypy` or `pyright`.